Once brand voice guidelines are ready, the user is to receive a summary of key findings. It reports how many open questions exist (if any), which voice attribute is strongest and which message is most effective, and how many sections were generated, broken down by confidence. Claude is told to present results this way by guideline-generation, a skill in the Brand Voice plugin that Tribe AI built for Claude Cowork.